**Troubleshooting an MCP client against a SEP-2575 server**

These entries cover Model Context Protocol servers built to SEP-2575 ("Make MCP Stateless", created 2025-06-18), the Final proposal that removed the initialization handshake. It is a historical record, so confirm behavior against the current MCP specification.

**Symptom: HTTP `404 Not Found` with JSON-RPC error `-32601`.**
The code means `Method not found`. A server MUST answer this way when a client calls an RPC that it does not support, and over HTTP the status MUST be 404. Calling `server/discover`, the discovery RPC, shows the server's capabilities.

**Symptom: `INVALID_PARAMS`, with `400 Bad Request` over HTTP.**
Check the request's `_meta` object, which holds the per-request metadata. A request that lacks any required field is malformed and the server MUST reject it. The required fields are `io.modelcontextprotocol/protocolVersion`, `io.modelcontextprotocol/clientInfo` and `io.modelcontextprotocol/clientCapabilities`. A client that sends them only on its first request will be rejected on the second.

While inspecting `_meta`, look inside `io.modelcontextprotocol/clientInfo` as well. It identifies the client software with the `Implementation` schema, which needs both `name` and `version`. Its other fields can be omitted.

**Symptom: requests succeed but no log messages arrive.**
This is the expected result when `io.modelcontextprotocol/logLevel` is missing from `_meta`. The field is optional, and without it the server MUST NOT send any log notifications for that request. Logging is opt-in per request, and this field took over from the `logging/setLevel` RPC. Set a level on each request whose logs you want.